Owen, a technical writer, works with Claude Code in VS Code on an ultrawide monitor. He would like the conversation to sit in a slimmer column, and when he reopens last week's long session, the early discussion about his style guide is no longer on screen.

Claude Code 2.1.347 (December 14, 2026) added something for each problem to its VS Code extension. The `claudeCode.transcriptWidth` setting accepts narrow, medium or wide and applies to the extension's new look, which since that release uses more of a wide tab by default. Owen can choose narrow for the slimmer column.

For the missing discussion, a "Show older messages" button brings back earlier messages. It serves reopened sessions that were compacted, meaning condensed, and also very long sessions. Clicking it lets Owen read earlier parts of the conversation again.